**`betas` and `resumption` work as a pair**

`betas=["resumption-2026-10-08"]` sends the beta header from the Python SDK, and `resumption={"type": "enabled"}` is the matching request field. Together they switch on Resumable Messages, the Claude API beta that lets a long turn pause and continue. A turn's first request has no token; every later request of that turn adds one as `resumption.token`.

```python
import anthropic

client = anthropic.Anthropic()

with client.beta.messages.stream(
    model="claude-opus-5-6",
    max_tokens=32768,
    messages=[{"role": "user", "content": "Write a 20,000-word guide to SQL indexes."}],
    resumption={"type": "enabled"},
    betas=["resumption-2026-10-08"],
) as stream:
    response = stream.get_final_message()
```